**Q: My understanding is that the Promptless plugin only lets Claude look things up in our docs, and any edits still have to be made by hand. Is that right?**

No, the plugin goes beyond lookup. According to the Promptless listing on the Claude marketplace, connecting Promptless lets Claude do three things: search across every page of your documentation, read and edit content directly, and ship changes. The tool list matches that description. Next to `search_documentation` and `read_documentation_file`, the plugin offers `edit_documentation_file` and `write_documentation_file`. So a request such as finding a page that describes an old feature and correcting it falls within what the listing says Claude can do once Promptless is connected, and the listing frames this as happening without leaving the conversation.